System access, expert review time and stakeholder sign-off are examples of the surrounding work that consumes most of the time between an enterprise agent prototype and production. An agent needs access to the systems it reads from and writes to. Subject matter experts must check whether its outputs are right, and the risk and compliance stakeholders who own any bad outcome must approve it. A prototype can take only days, but production takes far longer, particularly in regulated industries. This is the experience Anthropic's forward deployed engineers describe in the December 7, 2026 article "How Anthropic's engineers turn ideas into AI agents."